**Q: We've run agents in production for a while and are adding batched screenshot pruning. I assume pruning less often helps the cache but costs more tokens. Correct, and what values should we start with?**

That is the trade-off. In Anthropic's cache-aware rolling buffer for Claude computer use, `keep_n` is how many recent screenshots stay at full resolution and `interval` is how many are pruned per batch. Anthropic's May 2026 guide suggests starting at `keep_n = 3` and `interval = 25`, and both are tunable. A higher `interval` means fewer prune events and better cache efficiency, but a larger tail of full-resolution screenshots in context and so more tokens. Anthropic advises measuring cache hit rate and total input tokens on a representative trajectory, then adjusting.